Whenever a shopper on a furniture site types an order number, the assistant has to look up the shipment right then. The developer's workaround on Claude Fable 5.2 is to rewrite the opening instructions for that turn, which now produces 400 errors once thinking blocks are sent back.

A mid-conversation system message fits better. It's a `role: "system"` message appended after the latest `user` turn in the Messages API `messages` array, on the platforms where such messages are available. The message should do three things: name the tool, say that the call is required for this turn, and tell Claude to open its response with it. Leave `tool_choice` at `auto`, since forced values return a 400 error on `claude-fable-5-2`. Because the message is appended, earlier turns stay unchanged, so their prompt cache hits and thinking blocks stay valid.